Retry logic for Claude Tag Bundle attachments has two outcomes to expect. Adding a Bundle to a Slack channel or workspace that already has it yields `200` and the attachment record that already exists, with no second copy made. Removing it a second time yields `404`. In the beta Claude Tag API for Claude Enterprise organizations, these are the responses to a repeated attach and a repeated detach, and the returned record is the Bundle target.